**When cleared search results were still needed**

Say an agent using context editing (beta) on the Claude API lost something it required once older `web_search` results were cleared. Naming that tool in one option of tool result clearing (`clear_tool_uses_20250919`) stops its results from ever being removed, although they then take up context for good. A C# or Go developer sets `ExcludeTools`, and a Java or PHP developer sets `excludeTools`. The option's base name is `exclude_tools`.